Some skills in the Claude apps follow the state of the plugin they came in: turning the plugin on turns them on, and turning it off turns them off. These skills, directories of instructions, scripts, and resources that Claude loads for tasks, can't be removed while they belong to an installed plugin. To manage them, open the plugin's page, which you reach from your plugins list at claude.ai/customize/plugins/yours.